**Choosing a HashiCorp Vault login method for self-hosted Managed Agents**

A self-hosted Claude Managed Agents server can write the secrets of vault credentials (stored secrets that agents use) to HashiCorp Vault. The `secret_store` section of the settings file takes `type: hashicorp_vault`, an `address` such as `https://vault.internal:8200`, a `prefix` such as `cma-server/prod/`, and a login method. Three methods exist, and exactly one must be set.

| How the server runs | Method |
|---|---|
| Docker Compose | `approle` |
| Directly on a host | `approle` |
| The server Helm chart | `approle` |
| Your own Kubernetes install, with a service account token in the server pod | `kubernetes` is available |
| You need some other Vault login method | `token_file` |

**`approle`** uses two values: `role_id`, and a secret ID that the server reads from the path in `secret_id_file`.

**`kubernetes`** logs in with the server pod's service account token and is written `kubernetes: { role: cma-server }`. The server Helm chart leaves its pods without that token, which rules the method out for chart installs. When you do use it, bind the Vault Kubernetes role to the namespace and service account of the server. The `cma` namespace belongs to the sandboxes and is the wrong target.

**`token_file`** delegates the login. Vault Agent runs next to the server and writes its token to the configured path, such as `/run/vault/token`.

Chart users need one more step to deliver the AppRole secret ID. Store it in a Secret in the server's namespace and give that Secret's name in `server.extensionFiles.secretName`. Every key becomes a file in `/run/cma-server/extension-files/`, so a key called `secret-id` gives `approle.secret_id_file` the value `/run/cma-server/extension-files/secret-id`.